**A script that types "yes, continue"**

Someone maintaining a library catalog site wrote a bot that auto-replies whenever the coding agent pauses. The agent runs Claude Sonnet 5.5 at `medium` effort, the setting for how much it thinks. At `low` and `medium`, this model sometimes pauses to confirm a plan, asks a question it could answer itself, or stops after one part of a multipart task.

Try a higher effort level first. To stay at the same level, add this to the system prompt:

```text
Keep working until everything the user asked for is done, and only stop to ask when you can't go on without the user or before a risky step.

When the work the user asked for is done and checked, stop and report. Don't add features, tests, files, docs, or refactors that weren't asked for. If you think one would help, mention it at the end instead of doing it.
```

Claude Sonnet 5.5 then carries more work through, so sessions at those levels run longer and cost more. The maintainer's own rules about risky or irreversible actions still belong in the system prompt, because this text doesn't replace them.